When neither an organization's custom OpenTelemetry collector nor Anthropic gets any traces or logs from Claude for M365, one cause to check is the collector's address. A refused address stops telemetry to both destinations at once. The add-in refuses addresses under its address format rules, so compare the configured endpoint against those rules.